Twice a quarter, the maintainer of a vineyard-tour concierge signs in with elevated rights for housekeeping, then returns to editing the agent and finds the CLI still using the wrong identity.

Running `ant auth login --profile admin --scope org:admin` makes `admin` the active `ant` profile. Claude Managed Agents resources in the beta Anthropic Terraform provider (`anthropics/anthropic`) need a credential that acts in one workspace, so the switch has to be undone. The routine on the Claude API is to check before and restore after:

```bash
ant profile list                 # before the admin login: note the profile marked *
ant profile activate <profile>   # afterwards: the profile you noted
```

If no profile was marked, or `admin` was, activate another workspace login instead. If no workspace login exists at all, create one with `ant auth login --profile default`.